**Q: We added the Microsoft 365 connector in Claude. Does that mean Claude can now use every tool it comes with?**

Not automatically. Each Microsoft 365 connector tool depends on a Microsoft permission, and Claude can use the tool only once your tenant (your organization in Microsoft Entra) has approved that permission. A second layer of control exists on Team and Enterprise plans, where you can limit or block individual tools inside Claude. When you leave a tool with no limit, each member decides how Claude uses it. The exception is any tool that Anthropic limits or blocks, where members' choices don't override Anthropic's restriction.